Experimental features and new model capabilities on Claude Platform can be used before they join the standard API, and the way to reach them at that stage is a beta header. A developer who wants such a feature supplies the header value that the feature requires. Outcomes in Claude Managed Agents illustrate the pattern: this rubric-graded iteration feature is still in beta, so it calls for the value `managed-agents-2026-04-01`.